**Q: Does the Genius Council plugin ship ten separate skills, one for each council member?**

No. Genius Council, the Claude marketplace plugin by Lex from SigmaStudioz, includes a single skill, and its name is `genius-council`. The number ten refers to the named problem-solving habits that make up the council. That one skill weighs a real decision through all ten habits at once. Its description adds that it seats only the members whose way of working changes the answer on the supplied facts, and gives each seated member a take.